A museum's audio-guide generator, written with the Java SDK, needs to tell two kinds of interrupted Claude response apart: those that can be continued and those that can't. Its C# admin tool needs the same check.

With Resumable Messages (beta, header `resumption-2026-10-08`), a stopped turn is continued with a resumption token, and the response signals when there is none. At a `max_tokens`, `server_timeout` or `pause_turn` stop with no token, `stop_details` contains a `resumption` field of type `unavailable`. The names differ by SDK language:

| Language | Outer field | Inner field |
|---|---|---|
| Java, PHP | `stopDetails` | `resumption` |
| C#, Go | `StopDetails` | `Resumption` |

The Java generator reads `resumption` in `stopDetails`, and the C# tool reads `Resumption` in `StopDetails`. When the type is `unavailable`, each sends the job to a path that doesn't depend on a token.